**How latency levers are grouped and ordered**

A latency lever is a change meant to make a Claude API workload respond sooner. Levers are sorted by what they put at risk. Request and display settings cover caching, streaming and thinking display. Loop and output changes cover input tokens, the agent loop and output tokens. Tradeoffs cover fast mode, effort, model choice, thinking off and limits on the longest task. If nothing else dictates a sequence, test the groups in the order just listed. All three groups go through the eval, the test that checks results on the workload, and none is exempt.